Kenji is packaging know-how for Claude Code and is stuck sorting his material. Some of it is code, some is starter files, some is notes about database tables. Where should each go?

The skill-development skill in the plugin-dev plugin answers with three example skills, each based on what gets repeated:

- Rotating a PDF means rewriting the same code each time, so a `pdf-editor` skill stores a script, `scripts/rotate_pdf.py`.
- Building a frontend webapp needs the same boilerplate HTML/React each time, so a `frontend-webapp-builder` skill stores an asset, the `assets/hello-world/` template.
- Querying BigQuery means rediscovering table schemas and relationships each time, so a `big-query` skill stores a reference, `references/schema.md`.

Following these, Kenji's recurring code becomes a script, his starter files become an asset, and his table notes become a reference.